**`data` and `next_page`: the List Bundle Credentials response**

The response of List Bundle Credentials, a beta Claude Tag endpoint of the Claude API (`GET /v1/organizations/claude_tag/bundles/{bundle_id}/credentials`), has two fields. `data` is an array of `BetaClaudeTagBundleCredential` objects, the credentials on the current page, newest first. `next_page` is a string or null: a string is the cursor for the next page, and null appears on the last page.